Dispatching self-hosted Claude Managed Agents sessions to individual containers from TypeScript starts with an object that yields work items for the orchestrator to act on. Building it takes four inputs: the SDK client, the environment's ID, the environment key and a flag for whether a stop signal is posted after iteration exits.

```typescript
new WorkPoller({ client, environmentId, environmentKey, autoStop });
```

The class is `WorkPoller`, and its import path is `@anthropic-ai/sdk/helpers/beta/environments`. Each item it yields is the cue to start a fresh container.